Product filters in Claude Enterprise usage and cost queries needed one more value after December 18, 2026, if they list `chat_cowork_unified`, `cowork`, or `chat`. Some Claude Science plugin use stopped being counted under those three, although usage from before the change did not move. This affects the Usage and Cost Analytics API along with the Claude Enterprise Analytics API's usage and cost reports. The value to add is `science`, and adding it also brings in the Claude Science app.